**`media-erasure` role in my EFS S3 setup: what can it touch? Does it get the KMS key?**

It gets no access to the key. Of the seven IAM roles that give Anthropic access to your bucket in Enterprise Frontier Safeguards (EFS, beta) customer-owned storage on Amazon S3, the one ending in `media-erasure` is the only role with no permissions on the bucket's KMS key.

Its job has two parts: listing `media/`, and permanently deleting object versions under that prefix. The same permissions extend to the matching prefix `safeguards-data/media/`. The role does nothing beyond that listing and deletion.